**Odd thing in my Claude Managed Agents logs: one `bash` call ran straight away under `auto` and a later `bash` call paused for approval. Bug?**

That is expected. The `auto` permission policy makes its decision per call, not once per tool. For each call the server considers three things: which tool is being used, the input passed to that call, and the session content so far. Your two `bash` calls shared the tool, but they came at different points in the session and may have had different inputs, so they could get different outcomes.

Each evaluation ends with the call running, being denied, or pausing for your approval. If you need `bash` handled identically every time, give it `always_ask` or `always_allow` in a `configs` entry of `agent_toolset_20260401`.